On the Claude Messages API, `inference_geo` works from Claude 4.6 onward. The parameter chooses whether model inference runs only in US-based infrastructure (`"us"`) or in any available geography (`"global"`), and models earlier than Claude 4.6 don't support it. Any request to one of those older models that includes the parameter returns a 400 error, so it has to be left out. Older models are billed at standard pricing, and the 1.1x multiplier for US-only inference does not apply to them.